After registering her studio's trace collector with the Claude API, a game developer named Aiko wants proof that data can reach it, and she wants to know what to look for on the receiving side.

The Claude API's beta Telemetry Destinations endpoints include a test call for a destination, which is an OpenTelemetry destination registered for an organization:

```
POST /v1/organizations/telemetry_destinations/{destination_id}/test
```

The call sends one test span, a single trace record, named `anthropic.test`. It goes to the destination with the destination's registered headers, and the API reports what the destination answered. The span is sent once and without retries, so the reported answer belongs to that one attempt. Aiko can search her collector for the name `anthropic.test` to see whether it arrived.